**Changing your mind after revoking access**

If you removed Anthropic's access to your Amazon S3 bucket and now want an Enterprise Frontier Safeguards workspace (EFS is in beta) to use it again, the way back depends on how you built the IAM roles. Roles made with CloudFormation don't regain Anthropic's access through another deployment of the template, so talk to your Anthropic account team before choosing the bucket. Roles made with Terraform return with a later apply.